A maker of camera drones is launching a repair-by-mail program. Its Claude ticket router has never had a category for repair shipments, and the product lead asks how soon those tickets will be sorted dependably.

Adaptation speed is the success criterion for this question. It measures how quickly Claude can adapt to new categories or to changing ticket patterns. The test has two steps: introduce the new ticket types, then measure how long the model takes to reach satisfactory accuracy on them. More than 90 percent is an example of a satisfactory level.

The target is adaptation within 50–100 sample tickets. The developer defines the repair category, gathers sample tickets for it, and scores accuracy on the new category by itself, noting how many samples it took to pass the threshold. The same test applies when existing ticket patterns shift.